**Reasoning carries over in one direction only**

Earlier reasoning survives when a conversation goes from `claude-opus-5` to `claude-fable-5-2`, and it doesn't on the return trip. No error marks the loss, because the request to Claude Opus 5 still succeeds, and you aren't charged for what was dropped. Anyone whose routing or fallback logic sends Claude Fable 5.2 conversations to Claude Opus 5 should expect this. What the later turns lack is Claude Fable 5.2's thinking blocks, which Claude Opus 5 is unable to read.